Maren is a physiotherapist who wants to turn her clinic's scheduling idea into a company. The startup books on her shelf were written before AI tools could build software, and she wants one map of the road from a first idea to a large business that takes those tools into account.

"The Founder's Playbook: Building an AI-Native Startup," a guide published on claude.com, is built around that map. It starts from the view that AI is changing how startups get built, and it takes the four core stages of the startup journey and redraws them for those new conditions. The stages are Idea, MVP (minimum viable product), Launch, and Scale, in that order. Maren can find the guide among the resources on claude.com at https://claude.com/resources/guides/the-founders-playbook-building-an-ai-native-startup, where it is listed as an 85-minute read.